Amara is building an internal web form that lets office managers at a university relabel access groups in its Claude Enterprise organization. She wants the text box to reject bad input early, and she needs to know which fields the edit screen can offer.

The form will call the Claude API's Update RBAC Group endpoint, `POST /v1/organizations/rbac_groups/{rbac_group_id}`. Its body has a single parameter, `name`, which holds the group's name. It is optional and typed as a string or null, with a minimum length of 1 and a maximum length of 255. A valid body looks like this:

```json
{
  "name": "Engineering"
}
```

So the edit screen needs one field, which should refuse an empty string and anything longer than 255. Groups with source type `"scim"`, provisioned by an identity provider, cannot be modified via the API. The RBAC Groups API is limited to Claude Enterprise organizations.